Cataloguing a new object at a small museum takes three programs: an image viewer, a spreadsheet and a decades-old collections database that accepts input only through its windows and menus. A volunteer also checks by eye that the right photo is attached.

The computer use tool on Claude Platform operates a full desktop. Claude receives screenshots and issues mouse and keyboard actions, so it can drive any application a human can. It is meant for arbitrary GUI interaction that more specific tools can't reach: legacy software without an API, visual verification steps, or workflows spanning multiple desktop apps. The museum's routine involves all three.

```json
{
  "tools": [{ "type": "computer_toolset_20260801" }]
}
```

Computer use is also the slowest option, since Claude typically needs a fresh screenshot after each batch of actions. Use narrower tools wherever they cover the task.